**Does reading plugin marketplace details need a write-capable key? I only want names and IDs for a dashboard.**

No, `read:plugins` on an Enterprise Admin API key is enough. The Plugins API, available to Claude Enterprise organizations, has two read endpoints for marketplaces. `GET /v1/organizations/plugin_marketplaces` returns the list, and `GET /v1/organizations/plugin_marketplaces/{marketplace_id}` returns a single marketplace.

The Python SDK exposes them as `list` and `retrieve`. Iterating over the result of `list` fetches further pages automatically, so the loop below needs no paging code:

```python
client = anthropic.Anthropic()

for marketplace in client.organization.plugin_marketplaces.list(owner_type="organization"):
    print(f"{marketplace.id}: {marketplace.name}")

one = client.organization.plugin_marketplaces.retrieve(
    "marketplace_01Lp8uM5qS1yG6tV3aW4kQ7r"
)
print(one.name)
```